Pitch builder, KYC screener and Month-end closer are three of the ten agents in Anthropic's set of financial services agent templates, announced on May 5, 2026. The set covers tasks such as building pitchbooks, screening KYC (know-your-customer) files and closing the books at month-end. Anthropic counts these among the most time-consuming jobs in the field. Seven further agents complete the list of ten finance agents in Claude's plugin list.